**Reading an issuer's state after an update**

The 200 response of the Claude API's Update Federation Issuer endpoint shows the state of the trusted external OIDC identity provider. Polling information appears in `jwks_polling_disabled_at` and in `poll_status`, which holds `consecutive_failures`, `last_fetched_at` and `next_poll_at`. Configuration appears as `name`, `issuer_url`, `jwks`, `check_jti` and `max_jwt_lifetime_seconds`, next to the `id`. Creation, update and archiving each have a timestamp and an actor ID, such as `updated_at` with `updated_by_actor_id`. The `type` value is `"federation_issuer"`, and the object is a `FederationIssuer`.